Project tags in Claude Enterprise, which attribute spend to codes set on a project, don't reach every Claude surface. They don't apply to Claude for Office, Claude in Chrome, Claude Design, Claude in Slack and Microsoft Teams, Claude Meetings, Artifacts, voice mode, the Claude API, or the Claude Console. Claude Code on the web is excluded too, except in projects on the new version (beta). Claude Code also falls outside project tags when it's used through Amazon Bedrock, Google Cloud Vertex AI, a gateway, or an API key.